Two questions decide where an operator instruction belongs in a Claude Messages API request. Does it hold from the first turn to the last? Then it fits the top-level `system` field. Did it become relevant later, or would editing the start of the prompt invalidate the prefix stored by prompt caching? Then it fits a mid-conversation system message, a `"role": "system"` entry appended to `messages`. One request can use both on a supported model such as `claude-opus-5-6`, for example a fixed persona at the top and a new SQL rule added after many turns.